**Q: I have long conversations in progress on Claude Opus 4.8 with thinking turned on. If I switch models halfway through, does Claude Fable 5.2 lose the earlier reasoning?**

It keeps it. Claude Fable 5.2 reads the `thinking` blocks, the content blocks that hold a model's reasoning, from earlier Claude Opus 4.8 turns. A Messages API conversation that moves from `claude-opus-4-8` onto `claude-fable-5-2` therefore carries that reasoning forward.

In practice, you don't need to strip the Opus 4.8 thinking blocks out of your `messages` array before changing the model ID. Once the conversation is on Fable 5.2, pass `thinking` blocks back unchanged on every turn, including empty ones, and keep the history append-only.